**Q: Can Claude Duet help with the boring back-office stuff, like overdue invoices, payroll, and messages I never got to?**

It can help with all three, using connectors and plugins from the Claude Marketplace to reach the relevant apps. For communication, Claude Duet, Anthropic's proactive agent app, can find Gmail and Slack messages you missed and help you answer them. For billing, it can look in Intuit QuickBooks or Stripe for unpaid invoices and draft reminders. For payroll, it can prepare and run it in Gusto, filling in hours, bonuses, and reimbursements. Anthropic built Claude Duet to check with you before important actions such as sending an email, though it won't always ask first.